Six runtime fields appear in a hillclimb eval report that nobody configured: `web_searches`, `tool_calls`, `latency_s`, `cost_usd`, `in_tokens` and `out_tokens`. They form the default set of the renderer, the component that reads the hillclimb/v2 `state.json` and writes `report.html`. The renderer applies this set under one condition, namely that `state.json` contains no `perf_fields` entry.